**Who controls outside tools when Claude Code runs in the cloud**

A platform engineer named Tomás turned off the claude.ai integrations in his Claude Code settings with `disableClaudeAiConnectors`. He then started a cloud session and found the same integrations still available.

The delivery path explains it. These integrations are claude.ai connectors, meaning MCP servers connected through claude.ai. In a Claude Code cloud session, Claude Code doesn't fetch them; the cloud host passes them in, and connectors that a cloud host delivers stay on when `disableClaudeAiConnectors` is set.

Three controls govern connectors in cloud sessions, so those are where Tomás should look:

- the claude.ai organization settings
- the MCP allowlist and denylist settings that reach the session
- any `managed-mcp.json` file on the host that runs the session

An allowlist or denylist entry for a connector's URL may fail to match, since the host can pass the connector in under a different URL.